**Q: I searched a Claude model object in PHP for something named "context window" and came up empty. Under what name is it exposed?**

Look for `maxInputTokens`. In the Claude API PHP SDK, that property on a model is its context window. Fetch a single model by ID with `$client->models->retrieve($id)` and read the property from the result:

```php
$id = 'claude-opus-5-6';
$model = $client->models->retrieve($id);

echo $model->maxInputTokens, "\n";
```

Because `retrieve()` fetches one model directly, you can skip listing all models and searching when the ID is already known. If you don't have the ID yet, loop over `$client->models->list()->pagingEachItem()` and read each `$model->id`, then pass the one you want to `retrieve()`.